A pub-quiz generator on the Claude API is being tested for speed, and its developer spots an easy saving: the current setup was timed last week, so why pay to run it again next to every candidate?

That saving is off the table in a measured latency search, where many changes are weighed on an eval (a scored set of test tasks). The baseline, meaning the current setup, runs side by side with the candidates and is never dropped to save money.

A tight measuring budget is met in two other ways. The developer starts with whatever makes later runs cheaper, which means caching if input tokens dominate the cost of a run. If the money still falls short, the slice of quiz tasks gets smaller while the baseline keeps its place in each run.